The `thread` field belongs to Message Threads in the Claude API and cannot be set arbitrarily, because it follows rules of its own. It also does not combine with everything: some features are unsupported when it is used. Beyond the field itself, Message Threads come with their own availability terms and their own data retention terms, so both are checked for this feature specifically before adopting it.